**Questions and answers: Claude Mythos models, effort and Managed Agents in the cloud**

Effort trades response thoroughness against token use. In Managed Agents it is the `effort` value on the agent's model object or in a session's model override. In the Messages API it is `output_config.effort`.

*Can a managed agent on Amazon Bedrock use effort with Claude Mythos 5?*
That pairing is not listed. Amazon Bedrock lists Claude Mythos 5 for effort through the Messages API only.

*Which models does Amazon Bedrock list for effort in Managed Agents?*
Claude Mythos 5.2 and 5.1; Claude Fable 5.2, 5.1 and 5; Claude Opus 5.6, 5.5, 5, 4.8, 4.7, 4.6 and 4.5; Claude Sonnet 5.6, 5.5, 5 and 4.6; and Claude Haiku 5.5.

*Do all of those carry over to the Amazon Bedrock Messages API?*
Seven do not. Claude Mythos 5.2, Claude Fable 5.2, Claude Opus 5.6, Claude Opus 4.6, Claude Opus 4.5, Claude Sonnet 5.6 and Claude Sonnet 4.6 appear on the Managed Agents list alone.

*Is Claude Platform on AWS an alternative for Claude Mythos?*
No Claude Mythos model is listed for effort there. The Messages API and Managed Agents share these models: Claude Haiku 5.5; Claude Sonnet 5.6, 5.5, 5 and 4.6; Claude Opus 5.6, 5.5, 5, 4.8, 4.7, 4.6 and 4.5; and Claude Fable 5.2, 5.1 and 5.

*Which cloud platform lists effort for Claude Mythos 5 in Managed Agents?*
Claude Models on Google Cloud (Anthropic managed) does. Its Messages API and Managed Agents lists are identical, eighteen models each: Claude Mythos 5.2, 5.1 and 5; Claude Fable 5.2, 5.1 and 5; Claude Opus 5.6, 5.5, 5, 4.8, 4.7, 4.6 and 4.5; Claude Sonnet 5.6, 5.5, 5 and 4.6; and Claude Haiku 5.5.